Workspace keys are legacy Claude API keys that have no owner, and they continue to work when a user is removed from a Claude Platform workspace. Keys in the Claude Code workspace behave differently. That workspace, which Anthropic creates automatically when a member first signs in to Claude Code with a Claude Console account, binds each key to the member who created it. Removing that member makes the key stop working.